A Claude API organization on standard rate limits can have its usage credits topped up automatically: when a chosen threshold is reached, the card on file is charged. This keeps service running without interruption. The limits picked for it have a second job, which is protecting against a surge in usage after an API key leaks or code misbehaves, so they should be considered carefully. The feature is auto-reload, switched on and configured on the Claude Console Billing page at platform.claude.com/settings/billing.